**Q: Our repo has an AGENTS.md with all our agent instructions, but no CLAUDE.md. Am I right that Claude Code will just ignore it?**

No. In a project that has no CLAUDE.md file, Claude Code reads AGENTS.md instead. A project that already keeps its instructions in AGENTS.md therefore works as it is, without renaming the file or copying its contents into a CLAUDE.md. The condition is the absence of CLAUDE.md: the fallback to AGENTS.md applies when Claude Code finds no CLAUDE.md in the project. It also depends on your version, since it needs Claude Code 2.1.277 or later, or 2.1.281 or later in some setups, such as on Amazon Bedrock or with telemetry off.